Amara works on a music school's lesson app. Now and then a call into Zoom's video library comes back with an error that she did not expect, and her logs record only that something went wrong. The app is written in React Native with the Zoom Video SDK.

For helper methods that return errors unexpectedly, the Zoom plugin's React Native troubleshooting guide, in the GitHub repository anthropics/knowledge-work-plugins, advises three steps.

First, confirm the in-session preconditions for the helper calls, meaning the conditions that must hold in the session before a given helper is called. Second, re-check the permission state on the mobile OS. Third, map and log the error enums, the enumerated error values, for diagnosis.

The third step addresses Amara's vague logs. Once each error enum is mapped and logged, she can see which error occurred and diagnose it alongside the precondition and permission checks.